**Checking that a restored deployment is ready for applications**

One test decides whether applications can call a restored self-hosted Claude Managed Agents server again: open a session with an unpaused agent and see whether it manages to run a command. Only then restart the applications. Client writes that came after the backup still sit in the database with the `_upgraded` name suffix, which can be dropped after it has served its purpose. Teams using the Files API have another task, identifying files whose contents have gone missing, and the command for that is `cma-server files audit`.